In code review for a chess-annotation service, one line draws a comment: the retry logic continues a stopped reply whenever the resumption type is anything other than `unavailable`.

That test is backwards for Resumable Messages, a beta feature of the Claude API that lets a paused turn continue. The object `stop_details.resumption` reads `{"type": "available", "token": "..."}` when resuming is possible. At a refusal it can be `available_on_other_model`, and new types can be added, so a "not unavailable" test lets those cases through. The reviewer proposes a positive check, written in Python against the parsed JSON body:

```python
resumption = response["stop_details"].get("resumption") or {}
if resumption.get("type") == "available":
    token = resumption["token"]
```

Only inside that branch does the service resume the turn. Every other case goes to code that looks at `stop_reason`.